**One script for both the skill and the hook**

A skill's rule can be enforced by reusing the check that the skill itself mentions. In Claude Academy's Claude Code example, `scripts/check-endpoints.sh` detects a `pii`-tagged OpenAPI schema field ending up in a log call or raised error. The `secure-api-review` skill tells Claude to run it, and a hook also runs it whenever a file in `claims-api/routes/` is edited. That hook is `.claude/hooks/api-policy.sh`. It depends on `jq`, and when that tool is absent or errors, Claude is told the edit went unchecked:

```bash
file=$(jq -er '.tool_input.file_path') || {
  echo "API policy hook: jq is missing or failed, so this edit was not checked." >&2
  exit 2
}
```